Marisa runs operations for a regional furniture delivery company. She wants software that can take a messy goal, work out the steps and carry them out alongside her dispatchers, and she asks a contractor which model such a system could be built on. The contractor points her to Claude, Anthropic's model. Anthropic's AI agents solutions page (claude.com/solutions/agents) presents Claude for this kind of build: "With Claude, you can build AI agents that plan, act, and collaborate more effectively." The three verbs line up with Marisa's list of working out steps, carrying them out and working with people. The page also states what Anthropic says builders get from the model, namely "superior reasoning and human-quality responses." These are Anthropic's own descriptions of its product, and they refer to Claude in general without naming a model version.